**I lost track of a batch ID. Can the Claude API show me the Message Batches I've submitted, and in what order?**

Yes. The Claude API has a List Message Batches endpoint for this. A Message Batch is a group of Message creation requests sent together, and this endpoint lists all of the Message Batches within a Workspace:

```
GET /v1/messages/batches
```

The ordering runs from newest to oldest: the most recently created batches are returned first. If you submitted the batch a short while ago, look near the start of the list. Keep in mind that the scope of the listing is a Workspace. The path is the same one used to create a batch, but listing uses `GET` while creating uses `POST`.